Someone who works with Claude often on their own, and who needs more usage than the Pro plan provides, is the intended subscriber for the Claude Max plan. The deciding question is who will use the subscription. For an individual consumer with heavy, varied work, Max is the paid plan built for that need. For a company or other organization bringing Claude to a group of colleagues, the relevant options are Claude's Team and Enterprise plans.